# Glossary of Claude Tag Domain Terms

The terms below belong to the Claude Tag API, a beta offered to Claude Enterprise organizations only.

**Action.** The required object that says what a domain entry does. It has two values: `{"type": "allow"}` and `{"type": "block"}`.

**Bundle Domain.** The name used for a domain entry in the API reference and in error messages.

**`bundle_domain_id`.** The field in which `DELETE /domains/{domain_id}` reports the ID of the entry that it removed. Java calls it `bundleDomainId`, PHP `bundleDomainID`, and C# and Go `BundleDomainID`.

**Condition.** An additional test on the request, written in Common Expression Language (CEL) and returned in `match.condition`. It can be read through the API but not set. C# and Go expose it as `Match.Condition`, and Rust as `request_match.condition`.

**Domain entry.** A rule that belongs to one Bundle and joins a `match` object with an `action` object. Both are required when the entry is added.

**Entry ID.** The `id` string of an entry, recognizable by its `apr_` prefix. `GET /domains/{domain_id}` takes it and returns that single entry.

**Exact host.** A host such as `example.com`, which matches itself and nothing else.

**List request.** `GET /domains` under a Bundle's URL. The result is paginated.

**Match.** The required object that selects which requests an entry applies to.

**Read-only entry.** An entry whose boolean `read_only` field is `true`.

**Subdomain wildcard.** A host such as `*.example.com`. It reaches `api.example.com` and `eu.api.example.com`, at whatever depth, but it does not cover the bare `example.com`.

**Timestamps.** `created_at` gives the time the entry was added and `updated_at` the time of its latest change, both in RFC 3339 format.

**Type.** A constant: every entry in a response reports `bundle_domain`, next to the `bundle_id` of its Bundle.